Quoting the pass-rate gains for Anthropic's advisor prompts calls for a qualifier: the tested wording was a close variant of what is published. For the Claude API's beta advisor tool, where an executor model consults a stronger one, those gains were about 7 to 10 percentage points for Opus on tasks where it under-called and about 7.5 points for Claude Haiku 4.5 on coding. After measurement, both prompts gained an exemption letting `ls`, `cat`, `grep` and `find` run before the mandatory first consult. That exemption is the Hard rule's read-only carve-out.